"Fetch study info" is the opening stage of the GEO/SRA workflow in the nextflow-development skill of Anthropic's bio-research plugin. It queries NCBI/SRA, gets metadata, detects the organism and identifies the data type. A summary is then presented to the user, covering organism, genome, data type, pipeline, sample count and download size. The workflow's example summary reads Human, GRCh38, RNA-Seq, rnaseq, 12 samples (6 treated, 6 control) and ~24 GB.